A cloud agent in Anthropic's Minecraft workshop needs a way to reach its own participant's bot, and a participant may also opt in to a Minecraft wiki served over MCP. Bot access goes through a per-participant MCP endpoint, `/p/<key>/mcp`, which is relayed across the bot's outbound WebSocket. Wiki access comes from a Minecraft-wiki MCP server at `/wiki/mcp`, described as the opt-in lever for participants. Both are hosted by the Agent Battle event server in the anthropics/cwc-workshops repository.